A coworker sends Arjun, a logistics planner, a packaged set of instructions and scripts for summarizing shipment delays in Claude. Since it appears inside the Claude app, he supposes that Anthropic has already checked it and plans to start using it right away.

That assumption doesn't hold. The package is a skill, a directory that Claude loads to handle a specific task, and Anthropic doesn't review skills that someone shares with you or skills that you upload yourself. A skill's instructions, along with any scripts it carries, run as part of the conversation, so their contents deserve a look first. Before using it, Arjun should open the skill in claude.ai or the Claude desktop app and read its `SKILL.md`, the file that says when the skill activates and what Claude should do, and then go through its other files.